After a flagged session in a school-bus routing assistant, a developer wants to know what kind of repair to expect and whether a coding tool can draft it. Risk detection in self-hosted Claude Managed Agents attaches a recommended fix to most findings (single risky acts in a session). Examples include:

| Location | Fix |
| --- | --- |
| Agent | Turn off unneeded tools or change a tool's permission |
| Vault | Move a secret into a vault or replace it |
| Memory store | Edit or remove a memory |

Under **Fix with Claude Code**, choosing **Open in** sends a prompt to Claude Code in the terminal or to Claude Desktop. That prompt asks Claude Code to confirm the finding, propose the smallest change, and wait for your approval. Fixes that change a memory or pause an agent have no prompt, so the developer makes those on the linked page.